A computer science teacher who likes working in the terminal wants Anthropic's four teaching skills available in Claude Code. Outside Claude for Teachers, where they come already installed, the plugin or skills must be loaded manually, so she needs the exact steps.

Installing from the anthropics/k12-teacher-skills repository takes three commands, run in this order:

```
git clone https://github.com/anthropics/k12-teacher-skills
claude plugin marketplace add ./k12-teacher-skills
claude plugin install k12-education@k12-teacher-skills
```

The first command copies the repository from GitHub. The second adds the local `./k12-teacher-skills` folder as a plugin marketplace. The third installs the plugin, whose name is `k12-education`, different from the repository's name. The skills are written to use the Learning Commons Knowledge Graph connector, so the README advises adapting them if her environment does not have access to those tools.